**I've seen audits whose numbers didn't match the forecast. How do I avoid that when Claude Cowork scores renewals?**

Pull the core fields from Salesforce. With the Salesforce connector, set up under Customize → Connectors, Claude Cowork reads the renewal book, ARR (annual recurring revenue), account owner, and any logged exec commitments straight from the CRM. Salesforce acts as the authoritative record: when the renewal date, ARR, and owner come from it, the renewal risk audit and the forecast agree. Other inputs have their own origins. Call sentiment and the last QBR come from Gong, and product usage can come from a CSV in the working folder you point Cowork at.